Suppose a Python script needs to ask `claude-opus-5-6` one question and print what comes back. The script builds a client with `anthropic.Anthropic()`, puts the question in a `user` message, chooses a `max_tokens` value and names the model. The Anthropic Python SDK method that takes these values and calls the Messages API is `messages.create`.

```python
import anthropic

client = anthropic.Anthropic()
message = client.messages.create(
    model="claude-opus-5-6",
    max_tokens=1024,
    messages=[{"role": "user", "content": "Can you describe LLMs to me?"}],
)
print(message)
```